Where a session's model requests are served can be decided per session in Claude Managed Agents (beta), with no need for the agent to have a geography pinned beforehand. The requested geography is checked at creation time against the workspace's `allowed_inference_geos`. The pin covers only the session being created and leaves the agent resource alone. To set it, the create request passes `agent` as an `agent_with_overrides` object and includes `inference_geo` in that object's `model` value.